`/claude-api latency-optimize` grants no technique an automatic pass. The claude-api skill's latency workflow waits for two pieces of evidence before it calls a change to a Claude API application a win: the project's eval, its test of answer quality, must show that quality held, and a measurement must show that the wait fell. Both must come from the workload being optimized. Caching, streaming and limits are held to this standard too, on the grounds that every workload differs.